**Git error messages in Claude Code's Bash sandbox**

Four Git messages under Claude Code's Bash sandboxing each map to a fix made outside the sandbox or by restarting:

- `gpg: signing failed: No secret key`: commit outside the sandbox.
- `unable to unlink old`: finish the operation outside Claude Code.
- `could not lock config file .git/config`: run the command outside Claude Code.
- `Unable to create '…/index.lock'`: restart at the repository root.

Pressing `Ctrl+O` opens the transcript viewer, which shows which message appeared.